Processing massive amounts of security data and understanding complex technical information without extensive guidance were the two capabilities that decided one cybersecurity company's choice of AI model. That company is Stairwell, and Anthropic's case study reports these as the two key advantages for which it chose Claude, describing the second as a natural ability of the model.